**`/reload-plugins` in Claude Code**

`/reload-plugins` is a command you type in a running Claude Code session to apply plugin edits made on disk. Its output is a single `Reloaded:` line with counts.

```
/reload-plugins
```

To verify afterward that a particular skill loaded, type its command in the form `/plugin-name:skill`, such as `/my-plugin:hello` for a skill `hello` in a plugin named `my-plugin`. Alternatively, run `/plugin` and look for the plugin in the **Installed** tab.